The register for a Zoho Books ledger, in the month-end-prep skill of Anthropic's Small Business plugin, is made of three document lists. `list_invoices` takes `date_start`, `date_end` and `per_page` up to 200, and has a `status` filter for `paid`, `unpaid`, `overdue`, `draft` and `void`. `list_expenses` returns money spent, coded to an `account_name`, with `vendor_name` and `status`. `list_purchase_orders` returns open commitments to vendors. Documents marked `draft` or `void` are left out of the close. Claude keeps paging until `page_context.has_more_page` is false, because a single page is not the month.